# Briefing for Reviewers of Claude Code Plugin Skills

This briefing summarizes what the skill-development skill, part of Anthropic's plugin-dev plugin in the anthropics/claude-plugins-official repository, expects of a finished skill. It states that plugin skills are validated differently from generic skills, and its Step 5 ("Validate and Test") has eight checks, grouped here by theme.

**Location.** The skill directory must be in `plugin-name/skills/skill-name/`. A plugin's `skills/` directory sits beside `.claude-plugin/plugin.json`, `commands/` and `agents/`. A skill such as `skills/my-skill/` contains `SKILL.md` along with `references/`, `examples/` and `scripts/`.

**Frontmatter.** `SKILL.md` needs frontmatter with a name and description, and the description has to include specific user queries as trigger phrases.

**Body.** Two checks apply. The writing must be imperative/infinitive and verb-first: "Validate settings before use" and "To create a hook, define the event type" are correct, while the second-person "You must validate settings before use" is not. The file must also be lean, at ~1,500-2,000 words, with detailed content in `references/`.

**Bundled files.** All referenced files must exist, examples must be complete and correct, and scripts must be executable and work correctly. The two code directories have different jobs. In `examples/` are complete runnable scripts, configuration files, template files and real-world usage examples, which users can copy and adapt directly. In `scripts/` are utilities, namely validation tools, testing helpers, parsing utilities and automation scripts, which should be both executable and documented.